An internal tools team maintains a gateway that other engineers use to call Claude. A hand-edited config file records how much input and output each model accepts, and someone has to remember to update it whenever a model is added. Adding Claude Haiku 5.5 has just put that chore back on the list.

The Models API on Claude Platform can replace the manual copying. It lets code query a model's limits and capabilities programmatically, and that includes Claude Haiku 5.5, whose Claude API model ID is `claude-haiku-5-5`.

The team can have the gateway ask the Models API and build its checks from the answer instead of from typed-in numbers. As a sanity check, the published figures for Claude Haiku 5.5 are a 1M token context window and 128K max output tokens on the synchronous Messages API.